**Q: My understanding is that Qlane only runs test cases that I've already written by hand. Is that right?**

No. The Qlane connector in the Claude marketplace can produce test material as well as run it. Its listing names three things that a user can do:

1. Turn a diff, meaning a set of code changes, into a test plan.
2. Start a test run.
3. Start a QA baseline, which explores the app and writes its test cases.

The QA baseline is the clearest counterexample to your assumption, because the test cases come from Qlane's own exploration of the app. Qlane does its testing by running the app in a real browser.